Path Finder is the name of the final step in the Learn with Coursera plugin, which is listed in the Claude plugin marketplace. In this step the plugin reviews course curricula and validates that a course fits the user's role. It then recommends a concrete next step. The recommendation includes ratings, key topics, and a reason the course fits the user's specific situation.